**We run Claude Models on Google Cloud (Anthropic managed) under Legacy ZDR. I figured I'd just edit an existing workspace in the Console to use our bucket. Fine?**

Take a different route. On Claude Models on Google Cloud (Anthropic managed), an organization with a Legacy Zero Data Retention (ZDR) arrangement should use a new workspace for Enterprise Frontier Safeguards (beta) in the Claude Console. While creating that workspace, select the **Enterprise Frontier Safeguards** card and your Cloud Storage bucket.

There's also a step that comes earlier: talk to your Anthropic account team before you select the bucket. The reason is that Sealed Safety Data, which customer-owned storage is meant to keep in your bucket, might go to Anthropic-managed storage at first for organizations in your situation.